A headless host, meaning a machine without a browser, can still be signed in for command-line access to the Claude API. A developer may also prefer a different credential: an API key, Workload Identity Federation, or, when using Claude Models on Google Cloud (Anthropic managed), Google Cloud credentials. These are authentication options of the `ant` CLI, offered alongside the browser sign-in that `ant auth login` performs.